Lena, a technical writer turned developer, is used to explaining things in full paragraphs. She expects the notes that Claude Code saves after a session to look like documentation, and asks a colleague why they should be any shorter.

The `/revise-claude-md` command in the claude-md-management plugin, published in Anthropic's claude-plugins-official repository, sets the rule in its drafting step. It tells Claude to keep additions to CLAUDE.md, the project memory file, concise: one line per concept. The stated reason is "CLAUDE.md is part of the prompt, so brevity matters."

Each addition follows one format, with a command or pattern first, then a hyphen, then a brief description:

`<command or pattern>` - `<brief description>`

So if Lena's session turned up three useful ideas, the instruction calls for three short lines in that shape.